A SQL-migration helper on the Claude API seems lazy on large schemas: in tests it converts the first tables and then quits. The developer adds "finish every table" to the prompt, and the scores don't move.

Truncation is easy to misread as the model choosing to stop. Before trusting an eval, he should confirm that token and context limits won't clip any case. That takes two measurements from the case set, the longest prompt and the longest plausible correct answer, compared against the configured context window and `max_tokens`. If the full migration for his largest schema cannot fit under `max_tokens`, that case is testing the limit rather than the model. Any response that does get cut off must surface in the results as `status: truncated`, not as a wrong answer, so that clipped migrations can be told apart from incorrect ones.